> I wrote `if event.evaluated_permission != "ask": run_it()` for custom tools. Anything wrong with that?

Yes, it executes calls that should be skipped. On a Claude Managed Agents (beta) `agent.custom_tool_use` event, `evaluated_permission` tells your client whether to run the tool. With `allow`, run it. With `ask`, run it only once it has been approved. For any other value, don't run it.

```python
match event.evaluated_permission:
    case "allow":
        allowed = True
    case "ask":
        allowed = approved_by_user(event.name, event.input)
    case _:
        allowed = False
```

In this Python fragment, `approved_by_user` is your own function. The event's `name` and `input` give you what to display to the approver, and the same two fields are what you pass to the tool. An `ask` call also needs its decision sent back as a `user.tool_confirmation` before the tool runs.